**Five effort levels, one nullable entry**

Five effort levels can be checked for a given model through the beta Models API on the Claude platform: low, medium, high, xhigh and max. For four of them (`low`, `medium`, `high` and `max`) the entry's type is `BetaCapabilitySupport`, an object with a `supported` boolean. The fifth, `xhigh`, is typed as `BetaCapabilitySupport` or null, so a client should handle a null there. These effort (reasoning_effort) details, plus an overall `supported` boolean, make up the `BetaEffortCapability` object.